**A conversation about switching Claude models to cut input costs in a tool loop**

Priya had been reading the bills for a log-analysis agent on the Claude API. It ran Claude Opus 5.5 with thinking, the feature that has Claude reason before it responds, and it called several tools for each question.

"Input climbs with every request," she said. "Could we move to Claude Sonnet 5.5 or Claude Haiku 5.5 and stop paying for the old reasoning?"

Tom shook his head. "A model change won't remove that item. Those requests are all one assistant turn, since a tool loop lasts until Claude gives its full response. Inside a turn, every Claude model holds on to the thinking from the earlier requests. It's in the context when the next request is served, and it's billed as input."

"Every model? I remembered differences."

"Models do differ in which earlier thinking blocks they keep. For the turn that's still in progress, there's no exception."

"Why is it needed at all?"

"Claude is continuing one response. When our tool result arrives, it needs the reasoning that led to the call. So we return the assistant message whole, blocks in their original order."

Priya asked whether prompt caching reached those blocks.

"It does. A thinking block is cached along with the tool result that comes after it. There's one thing to avoid, though. If we change the `thinking` setting between a tool call and its result, cached messages miss. The API also serves that request with thinking off and returns no error, so we might not notice."

"Then the plan is to keep the setting fixed until the turn ends, and to count carried-over thinking as input whichever model we pick."

"Yes," Tom said, and he added both points to the ticket.